**Q: I open agent view with a specific model and permission mode, then leave it for hours. If Claude Code auto-updates, will my later dispatches forget those flags?**

Not on Claude Code v2.1.274 or later. After an auto-update, an agent view that you've been away from for about an hour can relaunch itself onto the new build. Version 2.1.274 made the relaunched view keep the dispatch defaults that you opened it with: `--model`, `--effort`, `--permission-mode`, `--allow-dangerously-skip-permissions`, and `--agent`.

Your worry matches the earlier behavior. Before that release, the relaunched view kept only `--cwd` and configuration flags such as `--settings` and `--mcp-config`, so sessions dispatched afterward started without those defaults. Agent view, opened with `claude agents` to manage background sessions, is in research preview.